The pairing rule of the Claude API's advisor tool (beta) sets two capability floors for the advisor, the model that reads the conversation and returns a plan or course correction. The first floor is the executor, the model that does the task. The second is Claude Sonnet 4.6. In general, an advisor must be at least as capable as both. The rule is only a general guide, and each executor model has its own list of supported advisor models that determines exactly which pairs are valid.